A trivia app runs a month-long league, and fairness means every player should face the same quizmaster agent even while the team keeps editing it. The developer has been freezing all changes until the league ends.

Claude Managed Agents versions make the freeze unnecessary. With the Anthropic Terraform provider, every change to an `anthropic_beta_agent` (a beta type) publishes a new version. The resource's `version` attribute begins at 1 and goes up with each apply that changes the agent.

Which version a session gets depends on what it names. A session given only the agent's ID uses the latest version. A session given the ID and a version stays on that version. The app can start league sessions with the ID plus the version from opening day, and start practice sessions with the ID alone to get the newest edits.